After signing in with the `ant` CLI to get an access token, an admin runs a request to replace the Claude Console organization's IP allowlist and receives a 403 with `api_key_sensitive_actions_disabled`. That code means the Admin API saw an API key on a sensitive action, a type of request that API keys can't perform by default. The likely cause is a leftover key in the environment, since the SDK and the `ant` CLI prefer the key whenever both credentials are set. Unsetting `ANTHROPIC_API_KEY` resolves it.